**Default for `channelsEnabled` by authentication method**

When the managed setting `channelsEnabled` isn't configured, the availability of Claude Code channels (research preview MCP servers that push events into a session) depends on how you authenticate. On claude.ai Team and Enterprise plans, channels are blocked until an Owner enables them. With Anthropic Console API key authentication, channels are permitted by default. The exception for Console is an organization that deploys managed settings: there, channels stay blocked until the `channelsEnabled` key is set.